**I assumed the Claude API parses memory tool results, so a reworded message would break things. My storage layer already produces its own messages. Must I translate them all?**

You don't have to. The return strings and behaviors specified for Claude's memory tool are recommendations. Claude reads whatever text arrives in the `tool_result` block, so an application that needs other wording can send it. For a missing path, the recommended `view` error is "The path {path} does not exist. Please provide a valid path.", and your own phrasing may stand in for it.

That flexibility covers the text only. Your client-side implementation still has to handle each of the memory commands, and it must reject paths outside `/memories`.